"Training simulators with live instructor" is the second Unity scenario for the Zoom Video SDK in the partner-built Zoom plugin for Claude, which is published in Anthropic's knowledge-work-plugins repository. The scenario embeds instructor-led sessions into simulation environments. Joins to the session are tokenized, and those tokenized joins are mapped to training cohorts, the groups of people being trained.